**Which Claude models can pause and resume a turn?**

*We run several models. Which ones work with Resumable Messages?*

Fourteen models support Resumable Messages, the beta feature (header `resumption-2026-10-08`) that continues a long response in a later request with a resumption token. Grouped by family, the model IDs are:

- **Fable:** `claude-fable-5-2`, `claude-fable-5-1`, `claude-fable-5`
- **Mythos:** `claude-mythos-5-2`, `claude-mythos-5-1`, `claude-mythos-5`
- **Opus:** `claude-opus-5-6`, `claude-opus-5-5`, `claude-opus-5`, `claude-opus-4-8`
- **Sonnet:** `claude-sonnet-5-6`, `claude-sonnet-5-5`, `claude-sonnet-5`
- **Haiku:** `claude-haiku-5-5`

Note that `claude-opus-4-8` is the only version 4 model on the list, and `claude-haiku-5-5` is the only Haiku model.